If the API rejects one of your MCP servers after a switch to Claude Opus 5.6, give that server a new name. This can come up when the starting model is Claude Opus 5.5, 5, 4.8, 4.7, 4.6, 4.5, 4.1, Claude Sonnet 5.5, or Claude Sonnet 5. From those same models, tool lists should be pinned (beta) in Messages API requests that use the MCP connector.